**Q: I scrubbed the filler out of my prompt in round one. Do I really have to check for it again each time?**

Yes, every round. When hill-climbing a Claude app against a fixed eval, each proposed change gets a de-fluff pass before it is applied. The pass cuts three kinds of text: platitudes, restatements of default behavior, and advice with no operational content, such as "be careful" or "think step by step." One cleanup at the start doesn't hold, because filler accumulates a single reasonable-sounding sentence at a time, and any new proposal can carry one. Read the proposed diff, remove the lines that fall into those three categories, and only then edit the real files.